**Q: I moved from an API key to an access token and dropped the token into `x-api-key`, same as before. Is that fine?**

No. On the Claude API, `x-api-key` accepts only a Developer API key, and access tokens don't go in it. It is an optional legacy fallback for `Authorization`.

Put your token in the `Authorization` header of the direct HTTP request:

```
Authorization: Bearer <token>
```

That header takes either kind of credential: `<token>` can be an access token or a Developer API key. `Authorization` is required on direct requests that call Claude unless `x-api-key` is set, so once you stop sending `x-api-key`, it must be present.